Wei, a Claude Ship admin at an online bookshop, set out to have Claude check pull requests. He flipped one switch, confirmed one dialog, and then nothing else appeared. A colleague had described several more screens, so Wei suspects that something broke.

What he saw can be normal for Code Review. Setup begins in **Organization settings > Claude Ship** on claude.ai, where an Owner or Claude Ship admin turns on the switch under **Review** and clicks **Turn on** in the **Turn on Code review** dialog.

The next step depends on the organization. If it already has the Claude GitHub App linked or repositories added, no other dialog follows and Code Review is on. Wei's remaining work is to add any further repositories he wants reviewed, then verify the setup with a test pull request.